Two stray null fields are enough to get a signed summary refused by the Claude API. They are `text: null` and `citations: null`, and in Python they appear when a `compaction` block from on-demand compaction (beta header `compact-2026-09-04`) is converted with a bare `model_dump()`. Using `client.beta.messages` is the first fix. Code that stays on `client.messages` and serializes blocks itself should leave the nulls out:

```python
block.model_dump()                   # adds the null fields; rejected
block.model_dump(exclude_none=True)  # use this
block.to_dict()                      # or this
```